# Decision Guide: One Skill or Several Plugin Components?

An author of a Claude Code plugin slash command can model it on either of two examples in `plugin-commands.md`, part of the command-development skill in the plugin-dev plugin (anthropics/claude-plugins-official). Both load the user's file with `@$1`, a file reference to the first argument.

**If the task needs specialized knowledge from one skill,** follow "Skill Integration", `commands/document-api.md`. Its description is "Document API following plugin standards" and it declares `argument-hint: [api-file]`. The skill is invoked by naming it in ordinary prompt text:

```markdown
Use the api-documentation-standards skill to ensure:
```

The list beneath that line asks for OpenAPI 3.0 compliance, the plugin's own formatting style, full coverage of endpoints and schemas, realistic examples and treatment of all error scenarios.

**If the task needs scripts, an agent, a skill and a template together,** follow "Multi-Component Workflow", `commands/complete-review.md`. It declares `argument-hint: [file-path]` and `allowed-tools: Bash(node:*), Read`, and it gives four of its five phases a different component. The variable `${CLAUDE_PLUGIN_ROOT}` supplies portable paths to the plugin's files.

1. A script performs automated analysis:
   ```markdown
   !`node ${CLAUDE_PLUGIN_ROOT}/scripts/analyze.js $1`
   ```
2. The code-quality-reviewer agent carries out the deep review.
3. The coding-standards skill handles the standards check.
4. The template `@${CLAUDE_PLUGIN_ROOT}/templates/review-report.md` shapes the report.
5. Recommendations finish the workflow.

**When dividing work between an agent and a skill,** the review example offers one split. The agent looks at structure and organization, error handling patterns, test coverage and the quality of documentation. The skill checks naming conventions, formatting, adherence to best practices and framework-specific patterns.